Three repairs exist for ``a `tool_result` that holds a `tool_reference` block``, a 400 error of async tools in the Claude Messages API. A call's first result is replaced, once the tool has finished, by one final result with only the blocks. A progress update loses the blocks and is dropped if nothing remains; if its `user` message is then empty, send no request until the call's next result is ready. A late result that ends the call loses the blocks, and gets short text on how the call ended if it's left without `content`. Claude doesn't receive what you remove.